**Q: My terminal won't accept the clipboard escape sequence Claude Code sends over SSH. How else can I copy text out of the remote session?**

There are two ways to skip that sequence, called OSC 52, and let your terminal do the selecting.

For a single copy, hold the terminal's native-selection key while you drag over the text, then use your usual copy shortcut, such as `Cmd+C`. The key is `Fn` in macOS Terminal.app and `Option` in iTerm2.

For the whole session, set `CLAUDE_CODE_DISABLE_MOUSE=1` on the remote machine, the one where Claude Code is running. Your terminal then handles text selection throughout the session.